A developer looking up a Claude model older than the 4.6 generation may find it listed with no `YYYYMMDD` date in its ID, even though the Claude API's ID for such a model includes one. Three platforms list these models that way, and each platform's model table holds the correct ID. They are Amazon Bedrock (`bedrock-mantle`), Claude Platform on AWS and Microsoft Foundry.